# How to set up IAM for Claude apps gateway on ECS with Amazon Bedrock

These steps follow Anthropic's AWS example of Claude apps gateway, the private endpoint through which Claude Code sessions reach Claude models. It is a working example rather than a supported production deployment, and it assumes a US region.

**1. Create the task role.** The gateway runs as `claude-gateway-task`, which trusts `ecs-tasks.amazonaws.com` and may only invoke Claude models on Bedrock. Its policy statement has to list the cross-region inference profiles and also the foundation models underneath them:

```json
{
  "Effect": "Allow",
  "Action": ["bedrock:InvokeModel", "bedrock:InvokeModelWithResponseStream", "bedrock:CountTokens"],
  "Resource": [
    "arn:aws:bedrock:${AWS_REGION}:${ACCOUNT_ID}:inference-profile/us.anthropic.*",
    "arn:aws:bedrock:*::foundation-model/anthropic.*"
  ]
}
```

In a non-US region, change the ARN prefix to match and add a `models:` block with that geography's inference-profile IDs.

**2. Create the execution role.** The ECS agent itself uses `claude-gateway-execution` to pull the image from ECR and to inject values from Secrets Manager. Attach the managed policy:

```bash
aws iam attach-role-policy --role-name claude-gateway-execution \
  --policy-arn arn:aws:iam::aws:policy/service-role/AmazonECSTaskExecutionRolePolicy
```

**3. Let the execution role read three secrets.** Allow `secretsmanager:GetSecretValue` and `secretsmanager:DescribeSecret` on `gateway-jwt-secret`, `gateway-oidc-client-secret`, and `gateway-postgres-url`. Write a separate ARN for each, ending in `-??????`, as in `arn:aws:secretsmanager:${AWS_REGION}:${ACCOUNT_ID}:secret:gateway-jwt-secret-??????`. The six question marks match exactly the six random characters that Secrets Manager appends. Avoid `*`, which would reach other secrets in a shared account.

**4. Submit the use case form.** Bedrock turns model access on by default in commercial regions, which leaves Anthropic's one-time use case form as the last account-level gate. If nobody in the account has submitted it, open the Bedrock console, choose an Anthropic model in the Model catalog, and fill it in. Access follows immediately after submission.